**Why Claude couldn't reach the folder overnight**

Tomás, a wedding photographer, asks Claude Cowork to sort client folders on his computer, quits every application, and goes to bed. The session itself does not stop, because Cowork sessions run in the cloud and keep going when the desktop app is closed or the computer is asleep. The folders, however, sit on his machine, and Claude reaches anything on a computer through the Claude Desktop app installed there. Local file access, browser use, and computer use all require the Claude Desktop app for macOS or Windows to be open and connected, even though the session runs remotely. For the sorting job, Tomás should leave the desktop app open until Claude finishes. For a task that uses none of his local files, his browser, or his computer, he can close the app freely.